Fatima's chess-coaching app shows players only the final advice. Her code receives Claude's reasoning text and discards it, and she would prefer not to receive it at all, provided that long multi-turn lessons still hold together.

The optional `display` field inside `thinking` in the Claude Messages API (`POST /v1/messages`) controls how thinking content appears in the response. It is available with the `enabled` and `adaptive` thinking types and takes two values. With `"summarized"`, thinking is returned normally. With `"omitted"`, the thinking content is redacted, but a signature is returned for multi-turn continuity. The second suits her lessons:

```json
{"thinking": {"type": "adaptive", "display": "omitted"}}
```

The default for `display` depends on the model, as do the thinking types that are accepted. Fatima sets the value explicitly, and uses `"summarized"` in her debugging build when she wants to read the thinking.